**Q: I'm writing a client wrapper for the Claude API's eligibility list download. Apart from the beta flag, which headers should it be able to pass through?**

Two more: `anthropic-version` and `anthropic-workspace-id`. The Download Eligibility List endpoint, `GET /v1/user_profiles/eligibility_lists/{eligibility_list_id}/content`, accepts both as optional strings. A request might set `anthropic-version: 2026-10-21`, for example, and a call through Claude Platform on AWS might set `anthropic-workspace-id: $ANTHROPIC_AWS_WORKSPACE_ID`.

Your wrapper should always include the `anthropic-beta` header with `platform-efs-attestation-2026-11-05`, because the endpoint is in beta and requests must send that value. Only platforms that Anthropic has approved for this can use the endpoint.